`shown()` is an example helper for approval prompts in the browser toolset, in beta in Anthropic's Python and TypeScript SDKs. The Python version is:

```python
import json

def shown(value: object) -> str:
    """A value as JSON, with every character outside printable ASCII escaped."""
    return json.dumps(value, ensure_ascii=True, indent=2)
```

When a `confirm` callable asks a person about one of Claude's calls, it should display the member (the action), the page's URL and the call's input. The URL and the input go through `shown()` first, since text from the page can end up in both.